**Q: Am I right that agent memory tools are file-based and carry information over from one session to the next?**

Yes, that matches how Anthropic's "Building Effective AI Agents" guide describes them. Memory tools let agents store and retrieve information outside the context window, using file-based systems that persist across sessions. The guide recommends them as a context management strategy for hierarchical multi-agent systems, where the orchestrator agent's context can become too complex and lead to overflow, degraded reasoning or coordination failures. It lists memory tools alongside context editing, which takes a different approach by clearing stale tool calls and results as token limits get close.